Priya manages onboarding for a warehouse team and has fourteen sessions for new hires. The trainer for one session is unavailable in the first week, so she needs to know what can slide. Asking Claude which items depend on which is a technique for planning course syllabi, and it works on anything being sequenced: a training plan, an onboarding path, or a reading list where some items build on others. Priya shares her session list and asks, "Which sessions depend on which?" That phrasing asks for structure, so Claude answers with a graph that shows where the order can flex. Claude's reading of the dependencies is generic, so she checks it against what she knows about the job before rescheduling.